The merchant agent in Anthropic's commerce-agents reference implementation has five skills, one per operational domain. They are performance-insights, catalog-listings, inventory-operations, pricing-promotions and marketing-campaigns. Anthropic's "A guide to the anatomy of effective commerce agents" says the merchant agent divides its instructions between system prompt and skills the same way the reference shopping agent does.